**Q: Do `source` and `summary` have to be present for a hillclimb state file to be valid? I have nothing to put in them yet.**

They don't. In the hillclimb state schema v2, used by the eval report in the Claude API skill, `source`, `perf_fields`, `metrics_md` and `summary` are all optional top-level fields of `state.json`. Only three arrays are required:

```ts
metrics:  Metric[],   // what each example is graded on
variants: Variant[],  // baseline first
examples: Example[],  // every row in the eval set
```

Pay attention to the order inside `variants`, because the baseline has to be listed first. `examples` must cover every row of the eval set. A state with just these three arrays renders fine as `report.html`.